**If I comment asking Claude Tag to fix a number on our dashboard, do I get a new URL to pass around?**

No, the link stays the same. When a comment sent to Claude asks for a change, Claude edits the page and publishes the update to the same link, so everyone with the page open sees it. There is nothing new to redistribute.

This applies to hosted pages that Claude Tag published from a Slack channel or a thread in a channel, which are the pages it watches for comments. To make sure the request reaches Claude, send the comment with **Send to Claude** or mention `@claude` in it.